A school counselor knows that a struggling teenager rarely states the problem outright. Distress comes out sideways, in odd phrasing or half-finished thoughts. She doubts that software reading student chats could pick up on it.

MagicSchool, the K-12 AI platform, ran into a related limit. Keanon O'Keefe, its Senior Product Manager for AI Trust, Safety, and Quality, told Anthropic that the off-the-shelf solutions the company was using "struggled with the nuance and complex language in these messages." For that reason MagicSchool began using Claude Haiku 4.5 as an LLM Judge, meaning a language model prompted to assess a message and decide whether to flag it. The judge has a narrow job. Its moderation prompt specifically identifies indicators of student self-harm or mental distress, the concerns where O'Keefe said the earlier tools had fallen short.